Editors at a magazine publisher upload their house-style bundles in claude.ai and Claude Cowork, while a developer pushes the layout team's bundles from a deploy script. An admin enables an automatic check on uploads and tells everyone that all bundles are now covered.

That check is Skill content scanning, which Claude Enterprise organizations can turn on for custom Agent Skills. Coverage depends on the upload route:

| Upload route | Scanned |
|---|---|
| claude.ai | Yes |
| Claude Cowork | Yes |
| Skills API (`/v1/skills` endpoints) | No |
| Claude Console | No |

The editors' Skills are covered once scanning is on. The deploy script uses the Skills API, so the layout Skills are not, and uploading them through the Claude Console would not change that. For any layout Skill from an untrusted or unknown source, the developer audits all bundled files before use: `SKILL.md`, scripts, images, and other resources.